# How to arrange includes in a Zoom Windows SDK project

These steps follow the Windows build-errors guide in the Zoom plugin for Claude (repository anthropics/knowledge-work-plugins). They prevent three compile failures caused by Zoom SDK headers that lack definitions they depend on.

**Step 1: use the four-part order.** The guide calls this order mandatory in every file. The Windows header comes first, `<cstdint>` second, other standard headers third, and Zoom SDK headers last.

```cpp
// 1. Windows header FIRST
#include <windows.h>

// 2. Standard int types SECOND (for uint32_t)
#include <cstdint>

// 3. Other standard headers
#include <iostream>
#include <vector>

// 4. Zoom SDK headers LAST
#include <zoom_sdk.h>
#include <meeting_service_interface.h>
```

**Step 2: check each file for `<cstdint>`.** It defines `uint32_t`, and it belongs right after `<windows.h>`, ahead of any SDK header. Add it to all `.h` files that include SDK headers, and to `main.cpp` or any other `.cpp` file that includes them directly.

**Step 3: put audio before participants.** The audio header supplies the `AudioType` enum, so it goes first. The guide warns that the reverse order fails to compile.

```cpp
#include <meeting_service_components/meeting_audio_interface.h>      // FIRST
#include <meeting_service_components/meeting_participants_ctrl_interface.h>  // SECOND
```

**Step 4: complete the renderer delegate header.** To clear the incomplete type error for the class `YUVRawDataI420`, include `<zoom_sdk_raw_data_def.h>`, which holds the full class definition. The guide's example places it after the renderer interface:

```cpp
// YourRendererDelegate.h
#pragma once
#include <windows.h>
#include <cstdint>
#include <rawdata/rawdata_renderer_interface.h>
#include <zoom_sdk_raw_data_def.h>  // Full YUVRawDataI420 definition
```